**Architecture sketch: a planner model with Claude Haiku 5.5 subagents**

A research tool divides its work between one planner and many subagents, small workers that each handle a narrow step such as pulling fields from a page or labeling a result.

*Subagent model.* Claude Haiku 5.5 fills this role. Subagent tasks sit among its intended uses, along with classification, routing and extraction, all of them high in volume and sensitive to latency. It ranks Fastest in comparative latency within the current lineup. Measured latency still depends on how long the prompt is, how long the output is and how much thinking effort is applied, so subagent prompts and replies are kept short.

*Planner model.* The candidates are Claude Sonnet 5.6, Claude Opus 5.6 and Claude Fable 5.2.

*Thinking.* All three candidates are "Adaptive (always on)", while Claude Haiku 5.5 is "Adaptive". Under adaptive thinking the model judges how much to think and effort steers it. Extended thinking, the manual `budget_tokens` mode, belongs to earlier models and plays no part in this design.

*Knowledge.* The reliable knowledge cutoff marks how far a model's knowledge is most extensive and reliable. Claude Haiku 5.5 and Claude Fable 5.2 share June 2026, and Claude Sonnet 5.6 and Claude Opus 5.6 share October 2026. Pairing either of the latter with Claude Haiku 5.5 gives the planner a later cutoff than its workers.

*Cache accounting.* Reads from the prompt cache are metered per model as a share of base input price: 10% on Claude Haiku 5.5; 5% on Claude Sonnet 5.6, Claude Sonnet 5.5, Claude Opus 5.6 and Claude Opus 5.5; 2.5% on Claude Fable 5.2, Claude Fable 5.1, Claude Mythos 5.2 and Claude Mythos 5.1.